`retrieve_advanced` is the Python hybrid search function in the Claude Cookbook contextual retrieval guide (September 13, 2024). It works in three steps. First it collects the top 150 results from semantic search and the top 150 from BM25 keyword search. Next it merges the two rankings with weighted Reciprocal Rank Fusion, giving 80% of the weight to semantic search and 20% to BM25 by default. Finally it returns the top-k results with the highest fused scores. The weights can be tuned to the use case and data.